**Q: `maxEffortLevel` vs. `modelSettings` in Claude Code: which one should I use to limit effort?**

That depends on how wide the limit should be. `maxEffortLevel` caps the effort level either for every model or per model, and the cap applies on every provider. `modelSettings` is organized around individual models: it keeps a saved effort level or a saved auto-compact window per model, and it can also cap one model's effort.

For a ceiling across all models, use `maxEffortLevel`. For saved per-model values, use `modelSettings`. Either key can cap a single model. Both can go in any settings file: user (`~/.claude/settings.json`), project (`.claude/settings.json`), local (`.claude/settings.local.json`), or managed.